**Can a Claude tool be called "get weather" or "weather.lookup"?**

Neither works, because spaces and dots fall outside the allowed characters. A client tool's identifier in the Claude API may contain letters, digits, underscores and hyphens, and it runs from 1 to 128 characters, so `get_weather` and `get-weather` both qualify. The rule is the regex `^[a-zA-Z0-9_-]{1,128}$`, applied to the `name` field. Beside it, each definition needs a plain text `description` (what the tool does, when to use it, how it behaves) and an `input_schema`. All definitions go in the request's top-level `tools` parameter.